A document inlined in every Claude API prompt can be cached or it can be deleted, but the same tokens cannot be saved twice. Adding both estimates would double-count them, and enough double-counting yields projected savings larger than total spend. The fix is to size each lever independently first, order them, and let higher-ranked levers keep the contested tokens while lower-ranked ones are marked down. This final markdown is the deflation of mutually exclusive savings ceilings.